**Is a sliding window (summarize the old part, always retain the newest ten turns) a one-time hit to reasoning on Claude Fable 5.2?**

No, it recurs. Claude Fable 5.2 has preserved thinking, so the Claude API validates `thinking` blocks against the history that preceded them. Each time your client compacts and keeps a verbatim tail, it has to strip `thinking` and `redacted_thinking` from the retained turns. A rolling keep-last-N scheme does this at every compaction and pays the cost every time.

Measure that strip against `drop_block`, the setting under which blocks that fail the check are dropped and the request is still served. If your model and platform support it, on-demand compaction (beta `compact-2026-09-04`) offers an append-only form of keep-tail compaction that is also worth measuring.